**Q: I assume the TouchDesigner plugin for Claude is confined to the project I open, so it can't touch anything else on my machine. Is that right?**

That assumption is mistaken. The listing for the TouchDesigner plugin in the Claude plugin marketplace warns that Claude gets full control of the project you allow. Claude writes Python and runs it inside TouchDesigner on your own computer, and according to the listing that code can reach your files, the network and other programs. You choose which project Claude controls, but the reach of the Python it runs extends past that project to those three things.